When a Claude Enterprise employee reports "I don't see the new experience" during a move to unified Claude, the first thing to try is a refresh of the Claude app. If chat and Cowork still don't appear as one experience, the helpdesk turns to Organization settings and the person's role, verifying that "Chat and Cowork unified" is enabled for the organization and for that role as well.